Claude Tag, the label under which the Claude Code changelog lists changes to Claude in Slack, had two confirmation changes recorded for version 2.1.295. The settings confirmation cards that Claude posts in a Slack channel stay open for 30 minutes instead of 10. Claude Tag admin settings also ask for confirmation before adding a channel manager moves that member to Custom roles, which can remove their other access.